**Get Service Account and Update Service Account**

Get Service Account and Update Service Account are two beta Claude API operations that address one service account through its `service_account_id`. They share a path and differ in method:

```
GET /v1/organizations/service_accounts/{service_account_id}
POST /v1/organizations/service_accounts/{service_account_id}
```

The GET request retrieves the account, and the POST request updates it. Each needs an OAuth access token with the `org:admin` scope; an Admin API key is not accepted.